The `debug-model` command, part of the financial-analysis plugin in Anthropic's anthropics/financial-services repository (Claude for Financial Services), relies on a skill called `audit-xls`. Its instructions tell Claude to load that skill with the scope set to **model** and then audit the financial model the user has specified. The instruction opens with these words:

```
Load the `audit-xls` skill with scope **model** and audit the specified financial model
```